**Who controls what in the Model Context Protocol**

One way to tell MCP (Model Context Protocol) server features apart is to ask who is in control. When the model is the one making the call, the feature is a tool. If control sits with the AI application, the feature is a resource. Where the user is in charge, it is a prompt. These three controlling parties, model, application and user, map one to one onto the three building blocks that MCP servers offer.